Two self-hosted Claude Managed Agents servers on Kubernetes need 116 connections allowed (58 each) before they stop using PgBouncer transaction mode for the 0.20.0 upgrade. On Docker Compose the figure is 29 per server. The allowance applies to the database and to any pool. Schedule the change for a low-traffic period, as some requests may fail during it. With capacity in place, pick one of the two replacements: a direct connection to the database, or PgBouncer session mode.